**Q: I'm designing a new Claude agent and want it cheap from day one. My plan is to build the multimodel architecture first and tune the small stuff later. Reasonable?**

Reverse that plan. On Claude Platform, the two multimodel strategies come near the end of the order of cost levers: first the advisor (a second model the main one consults), then the orchestrator (a model that delegates to subagents). Ahead of them are prompt caching and cache duration, input trimming, tool search, code execution for data files, the Batch API, a prompt audit, a model upgrade, effort changes (lower effort, re-running failures at higher effort) and output-length settings (shorter answers, a higher `max_tokens`). Fast mode is the only lever placed after them. Add a second model when your measurements show a gap that effort can't close.